A developer at a freight company runs an agent that fills in shipping forms. A cheaper model does the clicking and consults a stronger one when it gets stuck. She wonders whether the stronger model could take the mouse and dismiss a stubborn pop-up itself.

It can't. In the Claude API's advisor tool (beta), an executor model runs the loop and consults an advisor model for strategic guidance. According to Anthropic's May 13, 2026 guide to computer and browser use, the advisor runs without tools and without context management, so it cannot click or browse on her behalf. It only returns text advice, such as a plan or a course correction, and the executor then continues the work.

Anthropic's example pairs `claude-sonnet-4-6` as executor with this advisor entry in `tools`:

```python
{
    "type": "advisor_20260301",
    "name": "advisor",
    "model": "claude-opus-4-7",
}
```